**How `inputRequests` determines when an MCP client retries**

`inputRequests` is the optional field through which a server asks for input inside an `InputRequiredResult`, the incomplete response of Model Context Protocol proposal SEP-2322 (created 2026-02-03, Final). When it is present, the client MUST construct the requested input before retrying the original request. When it is absent, the client MAY retry immediately. A retry that answers an input request keyed `resolution` looks like this:

```json
{
  "jsonrpc": "2.0",
  "id": 2,
  "method": "tools/call",
  "params": {
    "name": "update_work_item",
    "arguments": {
      "workItemId": 4522,
      "fields": { "System.State": "Resolved" }
    },
    "inputResponses": {
      "resolution": {
        "action": "accept",
        "content": { "resolution": "Duplicate" }
      }
    }
  }
}
```